Sign in with Claude (beta) has shared restrictions for apps that wait for a sign-in result, whether the app opens the authorization URL or your own login page. Never let anyone paste the callback's URL, or a code from it, into the app. Where the callback can't reach the device that started the sign-in, as with a chatbot, don't start sign-ins. Also avoid starting them on a page that identifies a chatbot's or app's user from something a person can forward, such as a token in the page's URL or a code from the chatbot or app.